**`GET` and `POST /v1/organizations/spend_limits`**

`/v1/organizations/spend_limits` is the main path of the Claude apps gateway admin API, served once `gateway.yaml` has an `admin:` block. `GET` lists configured caps and accepts the query parameters `limit`, `after_id`, `before_id`, and `scope_type`, whose values are `organization`, `rbac_group`, or `user`. `POST` creates or updates the cap for a `{scope, period}` pair. This request lists only group caps:

```bash
curl -sS "https://claude-gateway.internal.example.com/v1/organizations/spend_limits?scope_type=rbac_group" \
  -H "x-api-key: $GATEWAY_ADMIN_WRITE_KEY"
```